The campaign-plan skill in Anthropic's marketing plugin names typical metrics for five paid channels. Search ads use CPC (cost per click), CTR (click-through rate), conversion rate and CPA (cost per acquisition). Social ads use CPM (cost per thousand impressions), CPC, CTR, CPA and ROAS (return on ad spend). Display/programmatic uses impressions, CPM and view-through conversions. Sponsored content uses engagement, leads and cost per lead. Events/sponsorships use leads, meetings and pipeline influenced.